A Claude plugin can contain four components: skills, commands, MCP connectors and agents. Chat, Cowork and Claude Code each load the components they support and skip the others. As a result, one plugin can do more in Cowork than in a chat conversation. Agents are an example: Cowork and Claude Code run them, while chat skips them except in a conversation with the unified Claude experience, which combines chat and Cowork.